A nonprofit's volunteer coordinator finds that their grant-writing app no longer charges its Claude usage to the nonprofit's account. Nobody remembers an email about it, and he wants to know what happened.

The app had been connected through linked billing, a beta feature of the Claude Console, and such a link can end in three ways. A user with the Admin or Billing role can unlink the app on the Linked platforms page, an app may let users unlink from inside it, and the app's team can unlink it from their side. However the link ends, the app then shows as Unlinked on the Linked platforms page, so that is the place to check.

The missing email is a hint but not proof. Admin and Billing members usually get one when the organization unlinks the app, and they may not get one when the app's team does.